Each night, a script for a property-listing site asks Claude to write descriptions of new apartments. Some mornings a few descriptions are absent, and the developer has scattered `print` calls around the code to see whether requests went out at all.

The Anthropic Python SDK can report this itself. It logs through Python's standard library `logging` module, and an environment variable named `ANTHROPIC_LOG` turns the logging on. The two values to choose from are `info` and `debug`.

For the nightly script, `info` fits, since at that level the SDK writes a log line for each request:

```bash
export ANTHROPIC_LOG=info
```

Running `export ANTHROPIC_LOG=debug` selects the more detailed level. That level adds request bodies and can include credentials, so its logs have to stay private.